The `securityContext` blocks in the example Kubernetes Deployment for Claude Code's self-hosted Agent Proxy restrict what the proxy's pod can do. The pod runs as non-root user and group 10001, uses 10001 as its `fsGroup`, and applies the `RuntimeDefault` seccomp profile. The container can't escalate privileges and drops every capability. Two pod fields also turn off the service account token mount and service links.

```yaml
spec:
  automountServiceAccountToken: false
  enableServiceLinks: false
  securityContext:
    runAsNonRoot: true
    runAsUser: 10001
    runAsGroup: 10001
    fsGroup: 10001
    seccompProfile:
      type: RuntimeDefault
  containers:
    - name: agent-proxy
      securityContext:
        allowPrivilegeEscalation: false
        capabilities:
          drop: [ALL]
```